Kenji has just edited the settings for his team's trusted login provider through Anthropic's API. He typed the provider's address from memory and wants to check it against what the tokens actually say.

The response to his call gives him what he needs. The Claude API's Update Federation Issuer endpoint, `POST /v1/organizations/federation_issuers/{federation_issuer_id}`, which requires an OAuth access token with the `org:admin` scope, returns a `FederationIssuer` object. That object represents a registered external OIDC identity provider, one the organization trusts for the RFC 7523 jwt-bearer grant. Its `issuer_url` must match the `iss` claim of the provider's JWTs exactly. Kenji compares the returned `issuer_url`, for example `https://token.actions.githubusercontent.com`, character by character with the `iss` value in one of the provider's tokens.